`attachments` lets the claude-api skill's eval report display images, screenshots and generated files inline. The files themselves are saved as sidecar files, and this structured slot points to them. For inputs to the Claude app, the slot goes on the case's row in `results.jsonl`. For outputs, it goes on the turn in the trace file, the per-case transcript, where it is an optional field of the turn shape:

```text
{role, content, thinking?, name?, attachments?}
```